**Can I cap what a Managed Agents session spends? I tried and got `model_not_budgetable`.**

Yes. The optional `budget` parameter of `POST /v1/sessions` in the beta Claude API sets an enforced spend ceiling for the session. Its amount is in cents, so "500" means $5. A session created without `budget` is uncapped.

The rejection you saw comes from a pricing requirement: every model the session can run must have a public list price. That covers the agent's own model and also the model of each callable agent. If any one of them lacks a public list price, the request is rejected with reason `model_not_budgetable`, so check your callable agents as well as the main one.